**I'm set up as a non-lawyer in the regulatory-legal plugin. I assume that means I need an attorney's sign-off just to pull up the open gaps report?**

No. In the gap-surfacer skill of Anthropic's regulatory-legal plugin (part of the claude-for-legal repository), status reports and tracking views do not require the compliance-certification gate, so you can view open gaps without it. The gate applies when you close a gap as resolved or produce something that certifies compliance with a regulatory requirement. If your Role is Non-lawyer, the skill tells Claude to ask at that point whether you have reviewed the matter with an attorney. Claude is instructed not to mark the gap closed or produce the certification without an explicit yes from you.